**Protecting users' MCP tokens when you assign roles**

Every user's MCP tokens are at stake when you decide which groups run a self-hosted Claude Managed Agents server. A caller at the top permission level can start a session with a vault that belongs to any user, not just to that caller. The role in question is `admin`. If an operations group asks for it and you wouldn't trust that group with all of those tokens, don't map the group to it.